A coding-bootcamp instructor has written half of a homework-feedback agent in Ruby. It already names GitHub's tool server and lists the platform's standard tools. She is considering a second agent just for GitHub work, because she assumes the two kinds of tools can't be mixed.

One Claude Managed Agents agent can carry both. An agent that uses an MCP server (an external tool server) lists an `mcp_toolset` entry in `tools`, and that entry can share the array with the built-in `agent_toolset_20260401`.

```ruby
agent = client.beta.agents.create(
  name: "Homework Feedback",
  model: :"claude-opus-5-6",
  mcp_servers: [
    {type: "url", name: "github", url: "https://api.githubcopilot.com/mcp/"}
  ],
  tools: [
    {
      type: "agent_toolset_20260401",
      default_config: {permission_policy: {type: "auto"}},
      configs: [
        {name: "web_fetch", enabled: false},
        {name: "web_search", enabled: false}
      ]
    },
    {type: "mcp_toolset", mcp_server_name: "github"}
  ]
)
```

The link between the two declarations is the string `"github"`: `mcp_server_name` repeats the server's `name` from `mcp_servers`, not its URL. Credentials for the server still come from a vault, the credential store that a session attaches with `vault_ids`.